Webhooks in Claude Managed Agents are POST requests that Anthropic sends to your HTTPS endpoint to report session state transitions. Their payloads are thin, containing IDs only, and they are signed with HMAC (a keyed message authentication code). You register a webhook in the Console. Webhooks are one of three ways to receive events, alongside streaming and polling.